**Purpose and obligation of the wait tool**

The wait tool (type `wait_20261101`, name `wait`) gives Claude a means of waiting for the result of an async tool call on the Claude API. Lacking it, Claude's only options would be to check the work over and over or to finish its turn with nothing to say. Declaring it brings a duty: Claude may call `wait` in any response, including when no call is running, and your application has to answer every such call.